Answers about customers or metrics can be checked when the evidence comes with them. A metrics question asked in a thread can return a chart together with the SQL that Claude wrote and ran, as long as the data warehouse is connected. A customer question can draw on support tickets, account notes and feedback channels together, with the underlying messages and accounts shown for each claim, once CRM and support tools are connected. Claude Tag does both after an admin connects those tools to the channel.